Practice can drift from a written AI policy, and a proposed new practice can raise a policy question of its own. A weekly drift sweep covers the first case and a direct query covers the second. The skill involved crawls outputs looking for practice drift, then drafts AI policy language updates. In the AI Governance Plugin (`ai-governance-legal`) from Anthropic's claude-for-legal GitHub repository, this is the `policy-monitor` command:

```
/ai-governance-legal:policy-monitor
```